**What a token count covers for async requests**

Token counting on the Claude API accepts requests that use async tools, and it applies the same rules as a Messages request. Three async-related items are part of the number it returns:

- the wait tool
- the text that the API adds to results
- any call that Claude still receives after a compaction summary

The second item isn't written by the application, yet it is counted.